Claude Opus 5.6 has its own timing rule for offering zero data retention (ZDR) to end customers, the customers of a company that builds on Claude Platform. For this model, an end customer must be eligible when you first serve them with ZDR on or after February 1, 2027. Being eligible means having a direct agreement with you and meeting Anthropic's eligibility criteria.